**What was the Makers Station at Code w/ Claude 2026? I saw it mentioned and assumed it was some kind of hardware demo.**

It was a hands-on activity titled "Build with Claude." Each participant had an M5Stack Cardputer, a USB-C cable and Claude Code. They told Claude what they wanted to build, and Claude handled two jobs: it wrote the code, and it flashed that code onto the Cardputer, meaning it loaded the program onto the device over the cable. The Makers Station invited people to try it once and then "come back and make something else," so a participant could go through the cycle more than once with a different idea each time.